Most of Wen's downloads succeed, but a handful of richer interactive pieces built by her marketing colleagues are refused with a `422`. She suspected a permissions problem and nearly asked for a new key.

The useful detail is in the error body. When the Compliance API's Artifact version download returns `422` with `error.details.error_code` set to `multi_file_unavailable`, the version cannot be returned as a single file, for example because it has more than one file. Wen should read the error's message and add `multi_file_format=zip` when the message says to:

```bash
curl "https://api.anthropic.com/v1/compliance/apps/code/artifacts/$ARTIFACT_ID/versions/$VERSION_ID?multi_file_format=zip" \
    -H 'anthropic-version: 2026-10-21' \
    -H "Authorization: Bearer $ANTHROPIC_COMPLIANCE_API_KEY"
```

That parameter asks for a ZIP archive of the version's files. It doesn't clear the error in every case: a Claude Doc's or a Claude Sheet's version with more than one file gets `multi_file_unavailable` with or without it.